The header value `experimental-claude-tag-2026-10-21` is always sent in `anthropic-beta` when Terraform reads a Claude Tag Slack channel through Anthropic's public beta provider, so a configuration does not need to list it. Further header values can come from two places: the `betas` set on the provider, and the optional `betas` list on the data source itself, `anthropic_beta_claude_tag_slack_channel`.

```hcl
# betas is left out; experimental-claude-tag-2026-10-21 is still sent
data "anthropic_beta_claude_tag_slack_channel" "plain" {
  id = var.channel_id
}
```